**A tool call still running when the conversation was compacted**

An agent on Claude Opus 5.6 starts a long build through an async tool, and the conversation hits its token threshold while the build continues. That running call and its most recent earlier result must still be sent unchanged, or later thinking blocks fail the prefix check. `system` and `tools` must also stay the same. Other messages from before that point are no longer compared. The dividing line is the threshold compaction block: message comparison starts there.